**Retrieving a flagged message from Anthropic's Compliance API**

To read a message that Anthropic has flagged for your organization's review, together with its request and its response, first check whether it was recorded with a user profile. If it was, put the ID of that profile in the `anthropic-user-profile-id` header. Then send a GET request that names the item by its `item_id`:

```
GET /v1/compliance/review/items/{item_id}
```

This operation belongs to the beta Compliance API, where it is named Get Review Item.